**Live progress, early processing and buffering pauses**

Some applications built on the Claude API want to display a tool's arguments while Claude is still writing them. Others want to begin work on partial results at the earliest moment, or find that the pauses of default buffered streaming make the product feel worse. If the developer is also prepared to write solid handling for malformed JSON, since the API will no longer validate it, these needs point to enabling fine-grained tool calling.